Priya has spent an afternoon on a retail checkout app with Claude and wants certain habits caught from now on. One of them she can state precisely. The others she can't quite list from memory.

The hookify plugin in anthropics/claude-plugins-official gives her three ways to create a rule. For the habit she can name, she passes an explicit instruction, and hookify analyzes the request and creates the appropriate rule file:

```
/hookify Don't use console.log in production files
```

For the ones she can't list, she runs the command without arguments, and hookify analyzes the recent conversation to find behaviors she wants to prevent:

```
/hookify
```

The third route is manual. She can write a file such as `.claude/hookify.my-rule.local.md` herself, with frontmatter fields `name`, `enabled`, `event` and `pattern`, and a message body underneath.